**Q: Which config keys turn on the EDR sensor in the Claude Desktop VM, and where do they go? Claude for Government, mixed Mac and Windows fleet.**

Two keys are needed. Set `coworkEDRIntegration` to the path of the vendor's package on the device, and set `coworkEDRIntegrationVendor` to the vendor's ID. Place both beside `bootstrapUrl`, in the computer-level profile on macOS or the machine-wide policy on Windows.

This feature is in beta, requires Claude Desktop 6.6395.1 or later, and applies to an approved vendor's endpoint detection and response (EDR) sensor. Once the sensor runs inside the virtual machine, it can send prompts, files, and Claude's responses to that vendor, and the Allowed network hosts setting doesn't limit its traffic.